# The Life of a Confluence Page in Four API Stages

This sequence traces one page through the Confluence Cloud v2 API, using the endpoints listed by the confluence-api skill in Anthropic's claude-tag-plugins repository.

**Stage 1: creation.** A page begins with `POST /api/v2/pages` and a body of this shape:

```
{"spaceId","status":"current"|"draft","title","parentId","body":{"representation","value"}}
```

The title has to be unique in its space, and `spaceId` and `parentId` are sent as numeric strings.

**Stage 2: reading.** Once it exists, the page is fetched with `GET /api/v2/pages/{id}`. The boolean `get-draft` is available here, as are flags that add related data, among them `include-labels`, `include-properties`, `include-operations`, `include-likes` and `include-versions`.

**Stage 3: revision.** Changes go through `PUT /api/v2/pages/{id}`:

```
{"id","status","title","spaceId","parentId","body":{...},"version":{"number","message"}}
```

Each update must set `version.number` to one more than the version the caller read. Without that increment, Confluence answers `409`. Earlier states remain reachable by passing a number in the `version` parameter of the single-page GET, which fetches that historical version.

**Stage 4: removal.** Sending `DELETE /api/v2/pages/{id}` performs a soft delete, moving the page to the trash. Two boolean parameters change what happens. With `purge`, the deletion is permanent, and it requires admin. With `draft`, the call deletes a draft.